`error.details.error_code` is the field of the response body that holds the specific error code when a request to the beta Claude Tag Create Bundle endpoint, `POST /v1/organizations/claude_tag/bundles`, fails. Its values include `bundle_limit_exceeded` (HTTP 400) and `api_key_scope_missing` (HTTP 403). Those specific codes are not the only possible failures, because the endpoint can also return the general HTTP errors of the Claude API.